**I noticed a Word extension for Claude and assumed Microsoft built it or at least signed off on it. Is it an official Microsoft integration?**

No, that assumption is mistaken. The extension in the Claude plugin marketplace is named Word (By Anthropic), and its listing states that it "is not affiliated with or endorsed by Microsoft Corporation." It works with Microsoft's product, letting Claude create, edit, format and manage documents in Microsoft Word on macOS through AppleScript automation, but that connection to Word doesn't mean Microsoft Corporation is affiliated with the extension or endorses it.